**Point and counterpoint: should every tool get `input_examples`?**

Two developers share a Python service on the Claude Messages API with Claude Opus 5.6. `input_examples` is the optional tool field that lists sample inputs, and their weather tool already uses it:

```python
response = client.messages.create(
    model="claude-opus-5-6",
    max_tokens=1024,
    tools=[{
        "name": "get_weather",
        "description": "Get the current weather in a given location",
        "input_schema": {
            "type": "object",
            "properties": {
                "location": {"type": "string"},
                "unit": {"type": "string", "enum": ["celsius", "fahrenheit"]},
            },
            "required": ["location"],
        },
        "input_examples": [
            {"location": "San Francisco, CA", "unit": "fahrenheit"},
            {"location": "Tokyo, Japan", "unit": "celsius"},
            {"location": "New York, NY"},
        ],
    }],
    messages=[{"role": "user", "content": "What's the weather like in San Francisco?"}],
)
```

**Point (Ines).** Copy this to all tools. The list sits in the tool's entry in `tools` and takes three lines. The New York line omits `unit`, which is allowed because only `location` is required.

**Counterpoint (Marek).** Those lines are paid for in input tokens. An example with a few flat values adds about 100, so these three add roughly 300. An example with nested objects adds about 200. The benefit is greatest for tools with nested objects, optional parameters or format-sensitive inputs, where concrete valid inputs show Claude how to use the tool more effectively. `get_weather` has an optional `unit`, and many of our other tools have none of those traits.

**Point.** At least mistakes are harmless, because the API rejects a bad example.

**Counterpoint.** It usually does, with a 400 error. There are cases where the check is skipped, a schema with a `pattern` being one, and then the invalid example reaches Claude while the request goes through.

**Agreed.** Examples go on the complex tools, and the service validates each example against its `input_schema` itself.